`interleaved-thinking-2025-05-14` is the beta header for interleaved thinking, the Claude Platform feature in which Claude reasons between tool calls. It applies to the Messages API and is required for Claude Haiku 4.5 and Claude Opus 4.5. No other model is listed as needing it. Those two models also have to use the deprecated extended thinking for interleaving to happen.